**Design note: who can reach the MCP tunnel proxy, and what it can reach**

This note covers a Claude Enterprise MCP tunnel installed with the Helm chart. The proxy is the stack component that passes requests to your MCP servers.

*Inbound access.* The proxy performs no authentication of its caller. Any process with network access to it therefore has network access to the MCP servers behind it. The chart includes a NetworkPolicy that blocks all ingress to the pods, but the block takes effect only when the cluster's network plugin enforces NetworkPolicy. Confirm that enforcement for the cluster you deploy to.

*Permitted destinations.* Routes, the name-to-URL pairs that tell the proxy where to send requests, must point only to MCP servers that require OAuth. The one addition is their authorization server, if sign-in needs it. It gets a route for OAuth sign-in through the tunnel in two situations: it runs inside your network, or its source-IP allowlist blocks Anthropic.

*Outbound addresses.* Server-side request forgery is limited with an address list. In `values.yaml`, add an `upstream` key next to `routes`, which makes its path `gateway.config.upstream`, and put an `allowed_ips` list beneath it. That list replaces the default private ranges instead of extending them. Fill it with the narrowest IPv4 ranges that still cover every server you route to.

*A check that needs a person.* The stack's setup component has no way to notice a wrong tunnel domain. Have an Owner open the tunnel's page in claude.ai and compare its ID and domain with the values in `values.yaml`. On a Docker Compose deployment, the file to compare is `.env`.